**Content capture and `otlpContentCapture` together for metadata only**

The Content capture checkboxes (an organization setting) and the `otlpContentCapture` key (a device setting) work together to keep content out of Cowork's OpenTelemetry events on Team and Enterprise plans. Three steps make events carry metadata only:

1. Save an empty Content capture selection, if the organization's settings show the checkboxes.
2. Deploy `otlpContentCapture` with the value `[]` to each device.
3. Keep each device on Claude Desktop 1.26832.0 or later, which follows both settings.

Chats and sessions that already started can carry content for longer.